Claude Platform 101 is a course on Claude Academy. It groups its lessons under five headings, in this order: "What is the Claude Platform?", "Teaching your agent", "Extending your agent", "Managed Agents" and "Building with Claude Code". After the lessons under those five headings, the course has a quiz.